**From a regression to a plot with what's already installed**

Fitting a statistical model calls for statsmodels, scikit-learn or scipy; preparing the data calls for pandas and numpy; drawing the result calls for seaborn or matplotlib. Claude finds all of them ready in its sandbox, along with sympy and mpmath for mathematics and the helpers joblib, pytz, python-dateutil and tqdm. They are pre-installed in the Python environment of the Claude API code execution tool, which can't download extra packages while running.